**Revoking is a separate job from archiving**

After an Owner archives a compromised MCP tunnel in Claude Enterprise, its tokens have still not been revoked. Unless the tunnel's banner read "This is a beta tunnel," in which case the step doesn't apply, the Owner has to revoke each one. A failed revoke gets reported to the engineer who runs the stack. To find the tokens, go to the **Tunnels** page, switch **Status** to **All**, open the archived tunnel, and work through both **Connect tokens** and **Setup tokens**.